Model Armor is designed to detect and block three kinds of threat at runtime: prompt injection, tool poisoning, and data leakage. That description comes from "Claude on Google Cloud: Monitoring and Securing Agents at Scale", the on-demand webinar from Anthropic and Google Cloud, which lists how Model Armor is designed to do this among the things attendees will learn.